Bank feed rules have four dedicated tools in Claude's QuickBooks integration: `bank_feed_create_rule`, `bank_feed_list_rules`, `bank_feed_update_rule` and `bank_feed_delete_rule`. Other bank feed tools include `bank_feed_sync`, `bank_feed_list_connections`, `bank_feed_list_transactions`, `bank_feed_categorize`, `bank_feed_get_match_candidates`, `bank_feed_review`, `bank_feed_undo` and `bank_feed_transaction_import_start`. These names come from the tool list of the Intuit QuickBooks Plugin in the Claude marketplace on claude.com.